The setting `inference_geo: "us"` requests US-only inference on the Claude API, and on Claude 4.6 and later models it raises the draw on Priority Tier capacity. Every input token and every output token then counts as 1.1 tokens. The multiplier exists because burndown rates, the rates at which usage depletes committed capacity, reflect the relative pricing of each token type, and US-only inference is priced at 1.1x on those models. Priority Tier is a legacy service tier available only under an existing commitment.